Ingrid runs throwaway lint-explanation jobs hundreds of times a day in a build pipeline. She never revisits them, and she has a cleanup script that deletes the conversation transcripts afterwards.

The Claude Agent SDK can skip the local transcript in the first place. In TypeScript, she sets the `persistSession` option to `false`. In Python, she sets the `CLAUDE_CODE_SKIP_PROMPT_HISTORY` variable to `1` in the `env` option:

```python
from claude_agent_sdk import ClaudeAgentOptions

options = ClaudeAgentOptions(env={"CLAUDE_CODE_SKIP_PROMPT_HISTORY": "1"})
```

Two limits apply. A session run this way can't be resumed, which is fine for Ingrid's one-off jobs but rules the setting out for anything needing a follow-up. Also, skipping the transcript does not stop all writes: some session files are still saved to disk.